**Which response fields changed in the Claude Enterprise Analytics API with the 2026-10-21 version? I maintain a cost dashboard and an activity chart built on it.**

Both of your views are affected. Claude API version `2026-10-21` made two changes to the Claude Enterprise Analytics API.

For the cost dashboard: the per-user cost report no longer has `actor.email`, and you read `actor.email_address` in its place. The per-user usage report changed in the same way, so update it too if you ever pull it.

For the activity chart: the activity summaries response no longer has `summaries`. The field to use is `data`.

Make both edits together with the header change to `anthropic-version: 2026-10-21`, because on that version `actor.email` and `summaries` are gone from those responses.